**Comparison: starting a service and rejoining one in the Zoom Contact Center iOS SDK**

The partner-built Zoom plugin in Anthropic's knowledge-work-plugins repository describes two sequences for the Zoom Contact Center iOS SDK that finish with the app pushing a view controller. One is service initialization and the other is the rejoin flow.

| | Service initialization | Rejoin flow |
|---|---|---|
| Number of steps | Eight | Four |
| First step | Build a `ZoomCCItem` | Configure the app URL scheme and the admin rejoin URL |
| Role of the item | It is built, given a channel type and populated | It is passed, already prepared, to the rejoin API |
| Service involved | The service instance that the app gets | The video service |
| Last step | Call `fetchUI` and push the returned view controller | Push the returned view controller in the completion block |

Both sequences use `ZoomCCItem`, the SDK's item object. During service initialization it is populated with `entryId` or `apiKey`, and the selected channel decides between them. With the item ready, the app gets the service instance, sets the delegate, calls `initialize(with:)` and calls `login()` where required, all before `fetchUI`.

Rejoining is organized around a URL. After the URL scheme and admin rejoin URL are configured, the app forwards the `open url` callback to its rejoin handler and calls the video service rejoin API.